**Glossary: six terms for browser and computer agents on Claude Platform**

**SDK toolset.** A class in the Python or TypeScript SDK that links Claude to a browser or a desktop. It runs the checks that the developer configures, forwards each call that passes, and builds the `tool_result`. One toolset class serves browsers and another serves desktops.

**Driver.** The code that actually operates the browser or desktop. The developer supplies it, either by starting from a provider's driver or by writing one.

**Browser use tool.** The tool underneath the browser toolset, through which Claude navigates, reads and interacts with webpages. It is made up of member tools, has a `browser_state` block, and comes with security considerations of its own.

**Computer use tool.** The tool underneath the computer toolset, through which Claude receives screenshots and works the mouse and keyboard. It consists of 17 tools, involves coordinates and image limits, and has a separate set of security considerations from the browser use tool.

**Messages API.** The API through which the toolsets are offered. The availability tables for the Claude API, Google Cloud, Amazon Bedrock, Claude Platform on AWS and Microsoft Foundry each show the Messages API with the status Beta. Managed Agents, by contrast, is marked as not available, so an application that wants either toolset class is built on the Messages API.

**Select models.** The beta covers specific models, and the set depends on the platform. Two entries are alone in their category. The Claude 4 series is represented only by Claude Opus 4.8, and the Haiku family only by Claude Haiku 5.5. Each of the two is listed on all the platforms that support the toolsets.